Imagine a retailer using Claude to adapt an English product announcement for Swahili-speaking customers. A faithful rendering of the words is one part of the job, but communicating effectively often depends on awareness of the readers' culture and region too. Anthropic's multilingual best practices for Claude address this under the heading of cultural context, which developers are advised to consider in addition to translation.